Calls rejected by the Claude API restrictions on `limited` networking sandboxes in Claude Managed Agents (beta) return a 400, 403, or 404 error. For a Messages API call that sandbox code makes with a key from a Claude organization other than the session's, the status is 403 and the message is:

```text
Access restricted by network policy. Contact IT Administrator.
```

Before December 14, 2026, the API accepts this particular call.